**Q: Research Desk workshop uses edgartools, so the app is Python, right?**

No. The Research Desk app, from the Claude Managed Agents workshop in anthropics/cwc-workshops, is built with Next.js and TypeScript. The web console sits in `src/`, and the server-side orchestration is in TypeScript files such as `src/lib/orchestrator.ts` and `src/lib/analysis.ts`.

The only Python in the whole system is `edgartools`, the library the agents use to read SEC filings. It runs inside the agents' sandbox, a cloud container where it comes preinstalled. The requirements listed for running the app are Node.js 22+ and an Anthropic API key with Managed Agents access.